**A feature that supported Claude Opus 5 after launch day**

Support for a new Claude model can reach a feature later than the model's own release. Claude Opus 5 came out on July 24, 2026, and one research preview on Claude Platform announced support for it on August 1, 2026. That research preview was Dreams, which counted Claude Opus 5 among its supported models from that day.